Montgomery County Food Bank reported in its Claude customer case study that biweekly overtime for drivers and warehouse associates fell from 99 hours to 11. The drop came after Claude helped analyze routing, shift patterns and delivery requirements. That analysis led the Texas food bank to stagger start times so that overtime no longer fell on the same few drivers. President and CEO Scott Burns credits the reduction in large part to the shift analysis Claude supported.